A job-interview practice app in C# has Claude critique candidates' code. Whenever the app introduces a new rule mid-session, it appends a sentence to the opening instructions and resends that longer string.

The Anthropic C# SDK handles this differently. The new rule becomes a `SystemMessageParam`, a mid-conversation system message inside `Messages`, and the top-level `System` property of `MessageCreateParams` keeps its original text. Both Claude API requests below send the identical `System` string:

```csharp
var first = await client.Messages.Create(new MessageCreateParams
{
    Model = "claude-opus-5-6", MaxTokens = 1024, System = "You are a code reviewer.", Messages = messages,
});

messages.Add(new AssistantMessageParam { Content = first.Content.Select(b => new ContentBlockParam(b.Json)).ToList() });
messages.Add(new UserMessageParam { Content = "Now review the calling code." });
messages.Add(new SystemMessageParam { Content = "From now on, include type annotations." });

var second = await client.Messages.Create(new MessageCreateParams
{
    Model = "claude-opus-5-6", MaxTokens = 1024, System = "You are a code reviewer.", Messages = messages,
});
```

The system entry directly follows a user message and either ends the list or precedes an assistant turn.